More context window use and input billing are the price of carrying old reasoning through a Claude API conversation. In return, prompt cache hits become possible from turn to turn, and model performance doesn't suffer. The `max_tokens` limit is unaffected by that old reasoning. These terms describe earlier-turn thinking blocks on the Claude models that keep them, for example Claude Fable 5.1 and Claude Haiku 5.5.